Aisha leads the AI rollout at a manufacturing company and has been collecting opinions on Claude's answers through a shared spreadsheet that few people fill in. She'd like feedback to come from inside the app.

In Claude Desktop on third-party (3P), version 20.3155.0 or later, users can rate a reply in the Claude tab with **Good response** or **Bad response**. Each rating adds a `custom3p_reply_rated` record to the telemetry export. The record holds the rating, the reason the user picked, and the comment the user typed, but not the conversation itself.

Claude Desktop sends ratings to her organization's OpenTelemetry collector, not to Anthropic, so she finds them by looking there for `custom3p_reply_rated`. The typed comment is exported even when content capture (`otlpContentCapture`) is off. If the collector refuses requests or can't be reached, the rating fails and the user sees an error.